Priya runs a three-person studio that maintains one app written in Flutter and an older one written natively for iOS. She already keeps an AI assistant open most of the day and wonders whether she could handle building, testing and sending out both apps from there.

Bitrise MCP addresses this. It is a plugin listed in the Claude marketplace on claude.com, and its purpose is setting up and managing mobile CI/CD (continuous integration and delivery) on Bitrise. The listing says it lets users build, test, and distribute iOS, Android, Flutter, and React Native apps from their AI assistant, so both of Priya's apps fall within the four supported kinds. The marketplace page carries an "Add to Claude" link, which opens in a new tab.